**What's in the On-Call Kit's STACK.md table?**

The `STACK.md` template in Anthropic's On-Call Kit (anthropics/oncall-kit) has one row for each of eight capabilities, the vendor-neutral names that the kit's skills use for tools: `metrics`, `logs`, `pager`, `code`, `alert-channels`, `incidents`, `deploys` and `flags`. Every row fills four columns: Capability, Bound to, Probe result and Notes. Above the table sits a header line with the generation date, the channel and the name of the prober:

```
Generated: {{date}} · Channel: {{#channel}} · Probed by: oncall-setup

| Capability | Bound to | Probe result | Notes |
|---|---|---|---|
```

The double-brace items are placeholders in the template.